**First browser agent here. How can I stop Claude from opening addresses outside the few sites my task needs?**

Give the toolset a URL policy. In the beta browser toolset of the Anthropic Python and TypeScript SDKs, that's a function taking a `BetaURLContext` and the URL string. To block a URL, it raises (or throws) `ToolError` with a message. To allow one, it returns nothing. Pass it to your driver's constructor as `url_policy=` in Python or `{ urlPolicy }` in TypeScript.

```typescript
function urlPolicy(ctx: BetaURLContext, url: string): void {
  if (!isAllowed(url)) { // your own host check
    throw new ToolError(`blocked: ${url} is not on an allowed host`);
  }
}
const browser = new MyBrowser(backend, { urlPolicy });
```

Without a policy, the SDK checks no URL. A policy covers `navigate`, so clicked links and redirects can still reach loopback, link-local, or private addresses.